A video editor at an online shop is scripting a job that makes two short clips, joins them and outputs a 4K file. He needs the exact commands, and he worries that joining the clips might degrade the picture.

The QuickDesign skill lays out this pipeline for its Topaz upscaler, with `...` standing for the generation options:

```bash
quickdesign video generate ... -o seg1.mp4
quickdesign video generate ... -o seg2.mp4

ffmpeg -f concat -safe 0 -i concat.txt -c copy final.mp4

quickdesign video upscale ./final.mp4 \
  --provider topaz --resolution 4k -o ./final-4k.mp4 --wait
```

The segments are generated at native resolution. The `ffmpeg` command is mux-only, so the skill says the join causes no quality loss. The last command upscales the joined `final.mp4` a single time with the Topaz provider and writes `final-4k.mp4`.